Olu administers shared build machines. His developers let an automated reviewer approve Claude Code's actions so they aren't interrupted all day, but he doesn't want that reviewer signing off on changes to `.git`, `.npmrc` or shell startup files.

Those locations are protected paths, the small set of paths that hold repository state and Claude's own configuration. In `auto` mode, Claude Code normally routes writes to them to the classifier, the model that reviews actions instead of the user, and the classifier decides.

Starting the session with `--restricted` removes that power: in such a session the classifier can't approve protected-path writes.

```bash
claude --restricted
```

The flag requires Claude Code v2.1.248 or later, so Olu checks the installed versions first. A restricted session also refuses `bypassPermissions` mode.